**Silence on quality clauses**

A supplier that does not mention the quality clauses has not accepted them. When the `supplier-quote-request` skill compares bids, it therefore displays "not stated" for that supplier and does not treat the silence as acceptance. If the skill makes a recommendation that depends on this point, the recommendation discloses the dependence. Anthropic's claude-for-manufacturing plugin sets this rule in its supplier-bid contract, for bids recorded with `quality_clause_acceptance: not_stated`.